Typical Invention/Application is the third evaluation framework in the Optimization Function Selection skill of Anthropic's bio-research plugin, described as useful for translational work, frugal science and global health. Its examples are the Foldscope, a paper microscope accessible to millions of students globally; a neglected tropical disease intervention, measured in quality-adjusted life years per $100; and a medical device, measured by the number of patients who can access treatment. It asks what problem is solved, how many people have it, how much better their life is once it is solved, and the cost per person helped.